**Q: I came across something called Earnings Reviewer while browsing Claude add-ons. What is it supposed to do?**

Earnings Reviewer is a plugin in the Claude marketplace, listed at claude.com/marketplace/plugins/earnings-reviewer. Its listing sums up the workflow in one line: "Earnings call and filings to model update to note draft." Read in order, that line names three stages. The inputs are a company's earnings call and its filings, the middle step is an update to the financial model, and the output is a draft of a note. The listing also carries an "Add to Claude" link and a list of the skills and components that the plugin includes.